NVIDIA OpenShell is open source secure runtime software from NVIDIA. It is designed to control what an AI agent can execute and reach while it works. As Anthropic describes it, OpenShell governs and monitors all AI agent behavior and enforces policies for every action. The software is released under the Apache 2.0 license and is available on GitHub and on NVIDIA's developer resources page.